**Designing a job queue for paused Claude turns. Plan: the resume token goes in a short fixed-width column, and workers retry whenever capacity frees up. Problems?**

Two of them. In Resumable Messages, a beta enabled with the header `resumption-2026-10-08`, the token has both a lifetime and a size. The lifetime means a worker can't count on resuming after an arbitrary delay. The size is what your column has to hold. Take both figures from the feature's request limits before you fix the schema or the retry schedule.

The token arrives in `stop_details.resumption`, and in a stream it is in the `message_delta` event:

```json
{"type": "max_tokens", "resumption": {"type": "available", "token": "Er0BCkYIBxgC..."}}
```

That example token is shortened. Queue a resume only when the type is `available`, on a supported model such as `claude-sonnet-5-6` or `claude-fable-5-1`.